The Microsoft 365 Admin Center is a place where admins can manage member access to the Claude for Excel, Claude for PowerPoint, Claude for Word, and Claude for Outlook add-ins. It is available in addition to the "Let Claude work across apps" setting, which Team and Enterprise organization owners use in Claude's Organization settings to control cross-app work between those add-ins.